**Working on numbers or ideas jointly with Claude**

A team that wants to edit a formula-driven spreadsheet together, with Claude as one of the editors, can use Claude Sheets. A team that instead needs a common space for mapping out ideas with Claude can use Claude Whiteboards. Access to either requires a paid plan, and each is a beta feature. As artifact types (work products opened next to the chat), they are also subject to an organization Owner's settings on Enterprise plans.